# Workshop script: showing a class that Claude can stream

This five-minute segment demonstrates streaming on the Claude Messages API with Claude Opus 5.6 (`claude-opus-5-6`), first in a shell and then in Python.

**Open with the idea.** Tell the class that a reply can be delivered incrementally, so a program can display the beginning before the end exists. In the request that creates the Message, the switch is `"stream": true`. The transport is server-sent events, usually abbreviated SSE.

**Run the shell version.** The `ant` command-line tool needs one additional flag on `ant messages create`, and that flag is `--stream`:

```bash
ant messages create --stream \
  --model claude-opus-5-6 \
  --max-tokens 1024 \
  --message '{role: user, content: "Hello"}'
```

Point at the flag and note that the model, token limit and message options are the same ones used for a request that doesn't stream.

**Switch to the editor.** The Anthropic Python SDK has a dedicated method, `client.messages.stream`, which is opened in a `with` statement:

```python
import anthropic

client = anthropic.Anthropic()

with client.messages.stream(
    max_tokens=1024,
    messages=[{"role": "user", "content": "Hello"}],
    model="claude-opus-5-6",
) as stream:
    for text in stream.text_stream:
        print(text, end="", flush=True)
```

**Explain the last two lines.** Iterating over `stream.text_stream` yields the reply's text as it arrives. The `end=""` argument keeps Python from adding a newline after each piece, and `flush=True` pushes each piece to the screen immediately.

**Ask the class.** Where is streaming requested in each version? The answers are the `--stream` flag, the `messages.stream` method, and the `"stream": true` field in a raw request.